"Consider being a bit more thorough where appropriate" is the sentence that a wine-pairing app's developer put into the system prompt for Claude Opus 5.6. Pairings for complicated tasting menus came back just as hasty as before.

How much Claude reasons on each request is governed by adaptive thinking, and there are two ways to steer it. Effort, with levels `low`, `medium`, `high`, `xhigh` and `max`, is the one to set first. Those levels are calibrated, while prompts react to exact words, so a soft sentence can do nothing. Raising effort makes thinking more frequent and deeper, though no level guarantees a thinking block.

If Claude still thinks too little at the chosen level, the remedy for wording that had no effect is more direct wording, such as this system prompt line:

```text
This task involves multistep reasoning. Think carefully before responding.
```